**`mcp_server_name` in a `tool_addition` block**

`mcp_server_name` is how a `tool_addition` block points at an MCP connector server when the server is added partway through a Claude Messages API conversation, a beta capability. The block gives the name and never holds the server's URL or token. Both remain in the request's `mcp_servers` list.

Entry in `mcp_servers`:

```json
{"type": "url", "url": "https://mcp.example.com/calendar", "name": "calendar", "authorization_token": "YOUR_TOKEN"}
```

Definition in the `tool_addition` block:

```json
{"type": "mcp_toolset", "mcp_server_name": "calendar"}
```